A beekeeping cooperative's assistant analyses hours of hive audio while members continue asking questions. The model ID lives in a config file that several volunteers edit, so the developer wants a startup check that rejects any model unable to take a slow tool's result later.

That ability is async tools on the Claude Messages API, available on select models:

```python
ASYNC_TOOL_MODELS = {
    "claude-opus-4-8", "claude-opus-5", "claude-opus-5-5", "claude-opus-5-6",
    "claude-sonnet-5", "claude-sonnet-5-5", "claude-sonnet-5-6",
    "claude-haiku-5-5",
    "claude-fable-5", "claude-fable-5-1", "claude-fable-5-2",
    "claude-mythos-5", "claude-mythos-5-1", "claude-mythos-5-2",
}
```

This Python set suits the Claude API, which offers async tools on all fourteen. Other platforms can offer fewer. Amazon Bedrock's list omits Claude Opus 5.6, Claude Sonnet 5.6, Claude Fable 5.2 and Claude Mythos 5.2, and the list for Claude Platform on AWS has no Claude Mythos model. A deployment elsewhere should narrow the check to that platform's models.